Speed and cost on Claude Haiku 5.5 are adjusted mainly through one setting, and its cheapest level is also its fastest. A developer who wants that level writes the value `low` under the `effort` key and nests it inside a parameter of the Messages API request, shown here with the Anthropic Python SDK:

```python
client = anthropic.Anthropic()

message = client.messages.create(
    model="claude-haiku-5-5",
    max_tokens=1024,
    output_config={"effort": "low"},
    messages=[{"role": "user", "content": "Name the main complaint in this review: [review text]"}],
)
```

The setting is called effort, and the parameter that holds it is `output_config`.